**Q: We just moved from an older Claude model to Fable. Our C# code still creates `WebSearchTool20250305()`. Is there a version with dynamic filtering we can use now?**

There is, as long as your platform allows it. The Claude API C# SDK has `WebSearchTool20260318`, the web search variant with dynamic filtering, for Claude 4.6 and later models, and that group includes Fable and Mythos. It is a non-beta tool, so the call stays on `client.Messages.*`:

```csharp
Tools = [new ToolUnion(new WebSearchTool20260318())]
```

Check where the model is hosted before you change the class. `WebSearchTool20250305()` remains the one to use on Vertex, on Foundry deployments hosted on Azure, and with models older than Claude 4.6. If any code path still targets one of those, leave the older class in place there.